Priyanka, a backend developer, is reviewing a teammate's Claude skill. The folder is called "Release Notes", the main file is skill.md, and the description contains a tag in angle brackets. She wants a list of naming and format rules to check against.

The development checklist in Anthropic's Complete Guide to Building Skills for Claude supplies one. The folder must be named in kebab-case, meaning lowercase words joined by hyphens. The file must be spelled exactly SKILL.md. Its YAML frontmatter, the block of fields at the top, needs `---` delimiters. The name field is kebab-case with no spaces and no capitals. The description includes WHAT the skill does and WHEN to use it. No XML tags (< >) may appear anywhere.

```yaml
---
name: release-notes
description: What it does and when to use it. Include specific trigger phrases.
---
```

She asks for a release-notes folder, a renamed file and no brackets.